**Q: If I understand right, the Zapier for Home Services plugin asks for a Google review once the job is finished. Is that how it works?**

That's right. In the Zapier for Home Services plugin, listed in the Claude marketplace, the component named `google-reviews` sends customers a review link when a job is marked complete. The listing names three tools in which that completed status counts: Jobber, Housecall Pro and ServiceTitan. The link is sent through Zapier, and the stated purpose is to get the business more Google reviews, one of the four office tasks that the plugin's listing highlights.